**Code review: a 50-tool support agent on the Claude API**

*Pull request summary: sends all 50 tool schemas with every request. In testing, long sessions ran out of context before the ticket was resolved.*

**Comment 1, on the failure.** The context window is the token space Claude has available while working on a task. Tool definitions take up part of it, and so do the `tool_result` blocks (the outputs of tool calls) that pile up turn after turn. This agent has many tools and runs for many turns, and either condition can use up the window before the job is finished. The 50 schemas are the part this PR controls directly.

**Comment 2, on the tool list.** A typical turn here uses two or three tools, such as an order lookup and a refund check. That matches the profile for tool search, a Claude Platform feature meant for agents with 10 or more tools where most of them go unused on a given turn. It cuts down the definitions loaded upfront.

**Comment 3, requested change.** Two edits are needed. First, mark the tool definitions with this setting:

```
defer_loading: true
```

Second, add a tool search tool to the request. Deferred definitions then remain outside the context window until Claude asks for them, and Claude discovers the ones it needs on demand.

**Comment 4, in reply to "won't this be slower?"** Slightly. Looking up a tool takes one extra turn, so there is a small latency cost. In exchange, baseline context usage drops by a large amount, because the window no longer starts out holding 50 schemas. Since sessions are currently dying from lack of context, I consider that trade worth making.

*Status: changes requested.*